Teams Calendar access in Claude's Microsoft 365 connector is read-only and applies to work or school accounts. Claude can review meeting information and read meeting transcripts, but it has no write access to this service. Transcripts carry an extra condition, because by default Microsoft doesn't let apps access Teams meeting transcripts. A Teams administrator has to allow transcript access before Claude can read them.